**Passing `organization_id` when listing plugin versions gives me a 400 for one org and a 404 for another. What's the difference?**

The two codes point to different problems on List Plugin Versions (`GET /v1/organizations/plugins/{plugin_id}/versions`) in Anthropic's Plugins API. A 400 is about format: the `organization_id` value must be the organization's UUID or its `org_`-prefixed ID, and anything else is rejected. A 404 is about which organization you named. For a `read:org_audit` or `read:compliance_org_data` key created for all of a parent's linked organizations, you get a 404 when the organization is not a child of the key's parent, or when the Plugins API is not available there. The API is unavailable to Claude Platform (Claude Console) organizations and to organizations with HIPAA readiness enabled.